**Q: Which RSVPify connector tools deal with adding guests, seating and check-in?**

Tools are the named actions that the RSVPify connector makes available to Claude for work in the RSVPify event operations platform. Those listed on RSVPify's Claude marketplace page for adding guests, seating them and checking them in include:

- `add_guests_from_contacts`
- `add_party_member`
- `assign_guest_to_seat`
- `assign_guests_to_table`
- `check_in_guest`

Going by their names, the first two add people, the two `assign_` tools handle seating, and `check_in_guest` covers check-in. The seating names differ in number: `assign_guest_to_seat` is singular, while `assign_guests_to_table` is plural.